**Stopping Claude Code from falling back to unsandboxed Bash commands**

A policy that enables Bash sandboxing but lacks one particular key lets Claude Code carry on with unsandboxed Bash commands after a failed startup check. Administrators can instead have Claude Code exit at that point and refuse sandboxed commands should sandboxing break mid-session. Two kinds of command can run even after such a mid-session failure: excluded commands, and those a developer types following `!`. The key that produces this stricter behavior is `sandbox.failIfUnavailable`, with the value `true`.